**Starting my first session in Claude Managed Agents and I see an `environment_id` argument. What is that, and where do I get one?**

It is the ID of an Environment, the container template that your agent runs in. The Environment is a separate resource from the agent, and you create it with its own call. In the Python SDK:

```python
env = client.beta.environments.create(name="ticket-triage-env")
ENV_ID = env.id

session = client.beta.sessions.create(
    agent=AGENT_ID,
    environment_id=ENV_ID,
)
```

The `id` on the object returned by `client.beta.environments.create` is the value you pass as `environment_id` to `client.beta.sessions.create`. `AGENT_ID` is the `id` returned by `client.beta.agents.create`, and passing it as a plain string, as above, runs the agent's latest version.